**Being listed does not always mean being covered**

Seeing a workspace on a Claude API telemetry destination's workspace list is not enough to tell whether the destination covers it. When the list works as `include`, a listed workspace is covered. When it works as `exclude`, the entry marks an exception, and the destination covers every workspace other than the listed one. In either mode the entry is expressed as the same object, `TelemetryDestinationWorkspace`.